Once a Claude Code plugin has an eval suite written, three decisions shape each execution of it: which plugin and cases to test, which tools the cases may use beyond the read-only ones, and how many runs, which models, what cost, and what output you want. All three are made on the `claude plugin eval` command line (v2.1.269 or later): the target argument handles the first, `--allow-tools` the second, and the remaining options the third. Runs call the model with your credentials, so they consume plan usage or API spend.